**The Restrictions tab of a custom role**

The Restrictions tab of a custom role lets an Enterprise organization restrict Claude Mobile apps for some people only. Create or open the role in Organization settings > Roles and select an option on that tab. A new role starts with all the capabilities, connectors, and models the organization allows, and access adds up across custom roles, so turn off anything these people shouldn't have before clicking "Save." Assign the role to a group, add people to the group, and set each person's role to Custom on the Members page. They then have only the access their custom roles give.